**Create User Profile on Google Cloud (Anthropic managed): URL**

Create User Profile registers one of a platform's end customers and returns the ID to send on requests for them. On Google Cloud (Anthropic managed), the endpoint sits under the `claude.googleapis.com` host, and the URL contains the project and the `global` location:

```
https://claude.googleapis.com/v1/projects/$ANTHROPIC_GOOGLE_CLOUD_PROJECT/locations/global/claudeOrganization/invoke/v1/user_profiles
```

The JSON body and the `anthropic-version: 2026-10-21` header are identical to those used on api.anthropic.com.